**Higher or lower group limit: which should we choose?**

*I see both options for people in several groups on our Claude Enterprise plan, and honestly I could argue for either. How do I decide?*

The Multi-group spend limit setting picks the limit for members who belong to more than one group with a spend limit, so the choice depends on how you structure your groups.

Choose "Lower group limit" when a large group gets a broad limit and you want subgroups with tighter budgets. For example, an all-staff group has a generous limit, and members who are also in an interns group get that group's smaller one.

Choose "Higher group limit" when the large group carries a conservative baseline and specific teams need more headroom, such as an engineering group with a larger limit than the all-staff group.